**`unsupported_request_behavior` spelled in each SDK**

`unsupported_request_behavior` configures the SDK thread helper for Claude API message threads (beta). Its `continue_unthreaded` value makes the helper send a conversation without `thread` when a 404 persists after a replay.

- Option name: `unsupportedRequestBehavior` in TypeScript, Java and PHP; `UnsupportedRequestBehavior` in Go and C#.
- Value: `:continue_unthreaded` in Ruby, `CONTINUE_UNTHREADED` in Java, `ContinueUnthreaded` in C#, and `BetaMessageThreadUnsupportedRequestBehaviorContinueUnthreaded` in Go.